A podcast producer named Devon has been sorting his AI use by counting hours, calling some episodes "light" and others "heavy." The tally tells him little when a co-host asks how AI figured in a given episode.

The Claude Academy course "AI Fluency for Creative Work" gives him a different test. In Lesson 7, "AI roles as Delegation outcomes," the five AI roles (No AI, Consultant, Tool Builder, Co-Creator and Medium) split along one dividing line: does AI-generated material appear in the final work that the audience encounters? For Devon the final work is the published episode and the audience is his listeners. He can ask that question of each episode, checking whether anything a listener hears was generated by AI. One stated aim of the lesson is to help learners make that decision more intentionally.